**My agent has a long conversation going that I really like, and I'd love to try a totally different approach from here without messing up what I have. Can the TypeScript Agent SDK duplicate a conversation?**

It can, through `forkSession()`. The function copies the transcript of an existing session into a new session. You then steer the copy somewhere else, and the original session stays as it was.

```typescript
function forkSession(
  sessionId: string,
  options?: ForkSessionOptions
): Promise<ForkSessionResult>;
```

Pass the UUID of the session you want to copy:

```typescript
import { listSessions, forkSession } from "@anthropic-ai/claude-agent-sdk";

const [latest] = await listSessions({ dir: "/path/to/project", limit: 1 });

if (latest) {
  const fork = await forkSession(latest.sessionId);
  console.log(fork.sessionId);
}
```

One limit applies: the original's file checkpoints are not carried into the fork.